**Q: New to Claude Managed Agents on Amazon Bedrock. Is there a way to watch how much a long-running session is consuming while it runs?**

Yes. The session event stream includes a usage event, typed `BetaManagedAgentsSessionUsageEvent`. It is a periodic snapshot of two things: the session's cumulative usage and its tracked list cost.

Because the figures are cumulative, each snapshot reports the session's totals so far, so you read the latest one and do not add snapshots together. To receive these events, open the stream for your session at `GET /anthropic/v1/sessions/{session_id}/events/stream`. Managed Agents on Bedrock is a beta API, and requests carry the header `anthropic-beta: managed-agents-2026-04-01`. The usage event arrives on the same server-sent event stream as agent messages and status changes.